**Q: Can merging two subagents hurt tasks that never needed both of them? What should I be looking at?**

The merge step of Anthropic's single-agent-loop-kit has a check for exactly this, because the merged agent holds both tool sets. It calls these the neighbours' tasks and asks for two things. Tasks that used to need only one of the pair should not have become slower or started making calls they do not need. Agents that ran before or after the pair should still get what they were given before. To find candidates, look at "Paths that changed" in the comparison produced by the kit's `compare.py` script, which lists tasks whose route moved.